**Why a Claude Code plugin shows marketplace metadata over `plugin.json`**

A plugin author might notice that Claude Code displays values from the marketplace entry even though `plugin.json` says something different. This follows from a change made on September 8, 2026 in Claude Code 2.1.265: the marketplace entry wins, and `plugin.json` supplies only what is missing from it. The precedence covers display metadata in two places, the Installed tab and the output of `claude plugin details`.